Where your identity provider exposes its signing keys determines one choice when connecting it to the Claude API. Keys that Anthropic cannot reach from the public internet, like those of a private Kubernetes cluster, are uploaded with `inline`. A JWKS endpoint you want to name directly calls for `explicit_url`. A provider with `/.well-known/openid-configuration` at its issuer URL can keep the default, `discovery`. All three are values of the JWKS source on a Workload Identity Federation issuer, which Anthropic uses to verify JWT signatures.